Is it one problem or three? That question faces a lone on-call engineer in an invented scenario where the inventory, checkout and cart services each trigger an alert, or page, within thirty minutes of one another at 2am. Answering it and producing the postmortem falls to a team of agents that the participant builds. Anthropic uses this fictional scenario as the premise of its Code with Claude workshop Ship Your First Managed Agent.